**Submodule fetching for a plugin in a subdirectory**

A subdirectory plugin is a marketplace entry whose relative source is a folder such as `./plugins/formatter`. When Claude Code v2.1.295 or later clones the marketplace repository, it fetches a git submodule for that plugin in three cases:

- The submodule is the plugin's directory or a directory above it.
- The submodule sits anywhere under the plugin's directory.
- A symbolic link committed to the repository has its target in the submodule.